**`provider: "custom"` in Claude Desktop's built-in `websearch` server**

In Claude Desktop on third-party (3P), setting `provider` to `custom` on the bundled `websearch` entry in `managedMcpServers` points searches at a server you run. Each search goes out as an HTTP `POST` to `customUrl`, used exactly as written with nothing substituted into it. The request carries `Content-Type: application/json`, any headers from `headers` and `headersHelper`, and the body `{"q": "<search terms>"}`. The helper path below is for macOS and Linux.

```json
{
  "managedMcpServers": [
    {
      "name": "Web search",
      "server": "websearch",
      "provider": "custom",
      "customUrl": "https://search.internal.example.com/v1/search",
      "headersHelper": "/opt/org/bin/search-headers",
      "toolPolicy": { "web_search": "allow" }
    }
  ]
}
```